**Safety Case file: locating a Transcript in the Case bucket**

The Safety Case file records where a flagged message's Transcript sits, in the field `transcripts[].object_key`. This applies to a workspace that has a Case bucket, and that bucket is where to look when the Safety Cases API can't read the message. If no Transcript exists, use your own logs. In either case, respond to the Safety Case within its 7 days.